Nadia works remotely on a mobile banking app, and her team coordinates in Slack. After finishing a task with Claude Code she often forgets to tell anyone, and questions sit unanswered in threads while she is deep in the terminal. She wants Claude to send those updates.

`slack-mcp` is the match: it allows Claude to post messages or reply to specific threads in Slack. It is an MCP server, a program that gives Claude Code new abilities through the Model Context Protocol. Because the MCP client is part of Claude Code, setup means registering the server with `claude mcp add [server-name] [command-to-start-server]`, where the brackets hold a name and the command that starts the server. Claude Code connects to it automatically at startup, and Nadia can then have Claude notify the team when work is complete.